After running every model and setting against his eval, a CTO asks only which one to pick. The eval-audit-and-sweep skill from Anthropic's "Picking the Right Model" workshop tells Claude to end a sweep with one or two sentences, not a table. Its sample wording, an illustration of the format rather than a measured result, reads:

> For this eval, `claude-sonnet-4-6` with `effort=medium` and thinking off reaches the same 94% pass rate as Opus at roughly one-third the cost per success ($0.021 vs $0.068) and half the latency. Consider Opus only if the 6% it additionally solves are disproportionately high-value.

The sample names a model, an effort level and a thinking setting. It compares pass rate, cost per success (total cost divided by passes) and latency with a bigger model, and says when that bigger model would still be worth choosing.